Hand-written HTTP calls to the Claude API can still connect API spans to an application's OpenTelemetry trace. With the Anthropic TypeScript SDK out of the picture, whether because of raw requests or a different client, the calling code must add the trace context of the active span to its outgoing headers. It does so by creating a `W3CTraceContextPropagator` and calling its `inject` method, using `@opentelemetry/core` together with `@opentelemetry/api`.

```typescript
function addTraceContext(headers: Record<string, string>) {
  const propagator = new W3CTraceContextPropagator();
  propagator.inject(context.active(), headers, defaultTextMapSetter);
  return headers; // send these with the Claude API request
}
```